**Adding step numbers to thinking text before resending it**

*For debugging, I prefix each of Claude's thinking blocks with "Step 1:", "Step 2:" and so on, then put them back into the conversation history. That seems harmless, since I'm only adding a label. Any catch?*

It breaks the loop. When a Claude API agent combines thinking with tool use, the thinking blocks have to go back to the API exactly as they arrived. A loop that edits them, or rebuilds them from their parts, receives a 400 error. A label is an edit. Keep the labels in your print statements and leave the history alone. In the Python SDK, appending the response content unchanged does this:

```python
messages.append({"role": "assistant", "content": response.content})
```